# Identity providers in Claude centralized management

A parent organization enrolled in Claude's centralized management can connect more than one identity provider, each with its own single sign-on (SSO) and directory sync. It can also route one email domain through several providers, an arrangement called a split domain. Both capabilities are in beta, on Enterprise plans and Claude Platform.

## What counts as one identity provider

The unit is the SSO application. An identity provider is one SSO application in an identity service, together with its SCIM provisioning when directory sync is in use. An enterprise application in Microsoft Entra ID qualifies, as does an app integration in Okta. Two SSO applications are counted as two identity providers, even when both live in the same tenant.

A directory is the set of users and groups that an identity provider syncs through SCIM. Each identity provider has at most one directory, so a provider used without directory sync has none.

## How users reach the right one

The email domain determines the route: users sign in through their domain's identity provider. Someone who can use more than one provider chooses between them at sign-in.

## Who administers what

Responsibility is divided between the parent organization and the child organizations under it.

| Administrator | Responsibility |
|---|---|
| Parent owners and admins | Manage identity providers and domains |
| Child organization admins | Keep their own organization's group-to-role mappings and choose which identity provider each mapping applies to |

Child organization admins also see which identity provider each synced group came from. When a new provider arrives, a parent owner or admin connects it and routes domains to it, and the child organization admins map its groups to roles.